The day a user's setup changes is a poor day for exact per-product comparisons in Claude Enterprise analytics. On that date, the user's activity can land partly under chat or Cowork and partly under the combined experience, with no guarantee about the division. This applies both when someone begins using Chat and Cowork unified (claude.ai chat with Cowork's features) and when it is turned off for them. Apart from those dates, the Claude Enterprise Analytics API can still place some of that user's activity, voice mode for instance, under chat or Cowork.